# Test plan: how an onboarding service handles each EFS status

**System under test.** A Python service that reads a customer's user profile from the Claude API after the customer has been marked eligible for Enterprise Frontier Safeguards (EFS), and decides whether onboarding may continue.

**Risk being tested.** EFS approval belongs to the user profile, and onboarding only asks Anthropic for it. Before approval, Anthropic can refuse the customer's requests in a workspace with EFS on. A service that equates "marked" with "approved" can send traffic that gets refused.

| # | Profile state | Expected behavior |
| --- | --- | --- |
| 1 | `programs.efs.status` is `pending` | Keep requests out of the workspace with EFS on and check again later. |
| 2 | Still `pending` after repeated checks | Keep holding, and flag the fix for a mark made under the zero data retention (ZDR) terms. |
| 3 | `active`, with `storage` and `human_review_exemption` both `active` | Continue onboarding. |
| 4 | `active`, with either feature `inactive` | Do not continue. If the feature stays `inactive`, flag it for troubleshooting. |
| 5 | `rejected` | Serve as a customer without EFS. |
| 6 | `programs.efs` is `None` | Report "no EFS status" and flag it for troubleshooting. |

**Notes on the cases.**

- Case 5 covers both a declined and a withdrawn customer. Assert that the service does not send the mark again, since a new mark doesn't alter a rejection.
- Anthropic usually decides within seconds, but the service must not assume a favorable result: a marked customer can still be declined.
- In case 6, `None` is the Python (and Rust) form of `null`. A Ruby port tests for `nil`, and a Java port for `Optional.empty()`.